Creating a Claude Managed Agents session with `ant beta:sessions create` returns JSON, and its `id` field is worth keeping:

```json
{
  "id": "session_01JZCh78XvmxJjiXVy3oSi7K",
  "status": "running"
  /* ... */
}
```

Sending a message to that session, listing its events and streaming them as they arrive all depend on this value. The matching `ant` CLI commands are `ant beta:sessions:events send`, `ant beta:sessions:events list` and `ant beta:sessions:events stream`, and each one receives the copied `id` through the `--session-id` flag.